Because Claude Opus 5 checks its work on its own initiative, anything that orders another round of checking spends tokens for nothing. Consider a coding agent whose system prompt says "include a final verification step for any non-trivial task" and whose harness, carried over from an earlier model, also inserts a separate verification stage. Each of these pushes Claude Opus 5 toward the pattern called over-verification. The fix is to take out both the prompt line and the extra harness stage, which lowers token waste with no loss in quality.